**Opening a Project beyond a list of named members**

If a Project's security findings are relevant across the company, adding people one by one is not the only route. Claude Security, a beta feature for Claude Enterprise accounts that finds vulnerabilities in code and suggests patches, supports two kinds of sharing for a Project (its group of scanned repositories). One kind assigns individual members a role of Full, Triage, or View. The other shares the Project with the whole org.